Real clock drift between a plant's systems is something its IT should hear about. So when a skew turns up and the user maintains that the time config is correct, Claude reports the finding and makes no override. A different case arises when there is no shared event to test against: the time config is then stored as declared but unverified and added to the gaps list of missing items. Both rules cover the offset self-check in the `onboarding` skill of Anthropic's Claude for Manufacturing plugin.